When a developer needs to look up one particular skill, or remove it, the request puts that skill's ID into the URL after `/v1/skills/`. Retrieval uses the GET method and removal uses the DELETE method:

```
GET    /v1/skills/{skill_id}   (retrieve)
DELETE /v1/skills/{skill_id}   (remove)
```

In the Claude API's beta Skills API, these operations are named Get Skill and Delete Skill.